When code that manages keys programmatically needs information about one API key in an organization, it can look that key up by ID through the Claude API. The request must be made with an Admin API key, and the response never contains the secret value of the key being looked up. This lookup is `GET /v1/organizations/api_keys/{api_key_id}`, the Admin API endpoint named Retrieve API Key in the beta organization API.